During a test of an online book club, the organizer tries to message a member who arrived late and can't find his name in the "send to" menu. Someone who left ten minutes ago is still listed. She reports it to the club's volunteer developer.

The app read the list of names once and never again. In a Zoom Video SDK for Web chat, the receivers list, meaning the users you can send messages to, should be refreshed when participants join or leave. The React `Chat` example in the partner-built Zoom plugin (anthropics/knowledge-work-plugins repository) does this by calling `chatClient.getReceivers()` again on the `user-added` and `user-removed` events:

```typescript
const handleUserChange = () => {
  setReceivers(chatClient.getReceivers());
};

client.on('user-added', handleUserChange);
client.on('user-removed', handleUserChange);
```

A single handler serves both events. The component's dropdown is built from the `receivers` state, so it shows the updated names.